**Q: Why would `docker build . > build.log` stay in the Claude Code sandbox when `docker *` is on my exclusion list? It's a single Docker command.**

The redirection is the reason. Even with a matching entry in `sandbox.excludedCommands`, the list of commands to run outside the Bash sandbox, Claude Code can keep a call sandboxed when it contains any of these, among other shapes:

* A redirection, such as `> build.log` or a `<<EOF` heredoc
* A command substitution
* A subshell
* A control-flow block such as `if` or `for`

One kind of redirection doesn't count: a redirection that only duplicates a file descriptor, as `2>&1` does. Your call writes to a file, so that exception doesn't apply.